**Structure of ASSESSMENT.md**

`analysis/$system/ASSESSMENT.md` is the assessment that the code-modernization plugin's modernize-assess command writes for a legacy system named `$system`. It has these parts, in order:

- Executive Summary (3–4 sentences: what it is, how big, how risky, the headline recommendation)
- System Inventory
- Architecture at a Glance
- Production Runtime Profile, or "no telemetry available"
- Technical Debt (top 10)
- Security Findings (a table tagged by CWE weakness category)
- Documentation Gaps (top 5)
- Relative Scale
- Recommended Modernization Pattern